**Timeline: How Reversia's Translation Layer Evolved**

Reversia, a Paris-based translation platform for Shopify stores, went through the following stages, according to Anthropic's case study on the company.

**Stage 1: A conventional engine.** The first version of Reversia ran on a conventional machine translation engine. Its output was overly literal, and it made significant errors when it processed HTML content. Each new language still required two to three weeks of manual work, spent coordinating translations, verifying internal links and checking that nothing had been missed.

**Stage 2: The benchmark.** After deciding to rebuild the translation layer on a large language model (LLM), the team ran a structured benchmark across multiple providers. Models were tested side by side on real merchant content in multiple language pairs. The four quality criteria were translation quality, contextual understanding, tone consistency, and the ability to handle glossary rules and HTML structure. Claude scored highest on all four; the case study does not name the version tested.

**Stage 3: Two models in production.** When the case study was written, Claude Sonnet 4.6 was the primary translation model. Claude Haiku 4.5 ran a secondary quality-check pass over all translated content and flagged inconsistencies before publication.

**Stage 4: Plans.** The team planned to upgrade to Opus 4.7. Two further uses of Claude were on the roadmap. With automatic quality scoring, Claude would evaluate its own translations before publication and flag segments below a confidence threshold, leaving merchants to review only what needed attention. Persistent brand memory would learn each merchant's preferences over time without additional glossary configuration.